A request that updates an organization's Compliance Settings through the beta Claude API endpoint `POST /v1/organizations/compliance_settings` (Update Compliance Settings) has two listed headers, and neither one is required. One holds a string, such as `2026-10-21`, and is named `anthropic-version`. The other holds an array of AnthropicBeta values and is named `anthropic-beta`. The desired `state` of the Compliance API travels in the request body.